**We're on the Team plan. Where are the per-channel on/off switches for Claude Tag? I only see one.**

On the Team plan, one switch is what admins usually get, although there are some exceptions. It is `Enable Claude Tag in Slack`, found on the Slack page of the Claude Tag admin settings; on the earlier admin page the same control is labeled `Enable Claude Tag on Default Slack`. In the usual Team setup there are no separate switches for individual workspaces or channels. Keep in mind how wide that single switch reaches: flipping it turns Claude Tag on or off in the channels of every connected Slack workspace at once.